An architecture firm wants an internal agent that drafts project schedules, built on Claude Managed Agents. The available workspace has Anthropic Human Review off, meaning Anthropic's reviewers don't examine what automated safety monitoring finds there. The developer needs to know whether agent sessions will run before she commits.

With that review off, Claude Managed Agents runs sessions only when three conditions are all true:

* The firm uses Claude Platform directly, with no cloud provider in between.
* The workspace uses Enterprise Frontier Safeguards (EFS), the program for bringing your own storage and doing your own review, for the firm's own organization and not to offer EFS to customers.
* No user profile is attached to the workspace.

Failing one condition is enough to block sessions. A workspace with review off but no EFS doesn't qualify, for example. In that case she uses a workspace with Anthropic Human Review on.